**Can I keep my Claude agents in git instead of creating them by hand?**

*Our team sets up agents and environments with one-off API calls, and nobody reviews the changes. Is there something declarative?*

Yes. Use `ant apply`, a command of the `ant` CLI for Claude Platform. It reads files and creates or updates the matching Claude API resources. Six kinds are covered: agents, environments, skills, memory stores, deployments, and vaults. Because the definitions are ordinary files in your repository, a change to an agent goes through the same review as a change to your code.

Check your installed version first, since `ant apply` needs CLI version 1.30.0 or later. A single file is applied like this:

```bash
ant apply agents/summarizer.md
```